# Code review: a first CLAUDE.md for Claude Code

A teammate submits this project CLAUDE.md, the file of instructions that Claude Code reads when a session starts:

```text
Format code properly, test your changes and keep files organized.
API conventions are in @"Design Docs/api-conventions.md" and the
overview is in `@README.md`, which Claude should load. Humans can
look at @docs/git-instructions.md but Claude doesn't need it.
```

**Comment 1: the rules can't be verified.** Claude treats this file as context, not enforced configuration, so say exactly what is wanted: an indentation width, a test command, a directory.

**Comment 2: it is one dense paragraph.** Group related instructions under markdown headers and bullets, which are easier for Claude to follow.

**Comment 3: the quoted import never loads.** A path wrapped in quotes isn't imported, even if its spaces are also escaped. Drop the quotes and put a backslash before the space in `Design Docs`.

**Comment 4: the backticks are on the wrong path.** Import parsing skips code spans and fenced code blocks. As written, the README reference is literal text and isn't loaded, while the bare git instructions path is imported even though it was meant only as a mention. Swap them.

The revised file:

```text
# Style
- Use 2-space indentation

# Workflow
- Run `npm test` before committing
- Git guide for humans: `@docs/git-instructions.md`

# Layout
- API handlers live in `src/api/handlers/`
- API conventions @Design\ Docs/api-conventions.md
- Project overview @README.md
```

The last two bullets now import their files, and the git guide stays plain text.